Only the plain HTTPS address of a repository, owner and name with nothing like `.git` on the end, is accepted when a Claude Managed Agents (beta) session mounts GitHub code. Send an SSH address or another variant and the request returns an `invalid_request_error`. The accepted pattern is `https://github.com/<owner>/<repo>`, and it goes in `url` (C#: `Url`; Go: `URL`). The resource's other mandatory field is `type` (C#, Go: `Type`), set to `"github_repository"`.